Help-desk staff at a publishing company keep getting screenshots from developers' remote sessions and need to turn each short label into a diagnosis. The labels come from the **Sandbox** row of the **Session info** card, which `/status` shows in a Claude Desktop SSH session (version 2.31226.0 or later) when the policy includes the sandbox. Most values map to a `reason` that the organization's collector receives.

| Value | Meaning or `reason` |
| - | - |
| **On · Strict** | Claude Code reports the policy's sandbox turned on and running |
| **Off · can't start** | `cannot_start` or `unsupported` |
| **Off** | `overridden`, and Claude Code reports no sandbox running |
| **On · not fully applied** | `overridden`, and Claude Code reports a sandbox that Claude Desktop can't match to the policy |
| **Couldn't check** | `unknown` |

One label, **Off · can't start**, covers two causes, so the session's message tells them apart.